**Configuring built-in and MCP tools on one Managed Agents agent (PHP)**

An agent in Claude Managed Agents can carry more than one toolset in its `tools` array. The agent toolset, which includes the `web_fetch` and `web_search` tools, can sit beside an MCP toolset, which refers to an MCP server that the agent declares. The Claude PHP SDK (1.0.0 or later for these `::with()` calls) builds both with classes from `Anthropic\Beta\Agents`.

```php
use Anthropic\Beta\Agents\BetaManagedAgentsAgentToolset20260401Params;
use Anthropic\Beta\Agents\BetaManagedAgentsAgentToolsetDefaultConfigParams;
use Anthropic\Beta\Agents\BetaManagedAgentsAutoPolicy;
use Anthropic\Beta\Agents\BetaManagedAgentsMCPToolsetParams;
use Anthropic\Beta\Agents\BetaManagedAgentsURLMCPServerParams;
use Anthropic\Beta\Agents\BetaManagedAgentsWebFetchToolConfigParams;
use Anthropic\Beta\Agents\BetaManagedAgentsWebSearchToolConfigParams;

$agent = $client->beta->agents->create(
    name: 'GitHub Assistant',
    model: 'claude-opus-5-6',
    mcpServers: [
        BetaManagedAgentsURLMCPServerParams::with(
            name: 'github',
            url: 'https://api.githubcopilot.com/mcp/',
        ),
    ],
    tools: [
        BetaManagedAgentsAgentToolset20260401Params::with(
            defaultConfig: BetaManagedAgentsAgentToolsetDefaultConfigParams::with(
                permissionPolicy: BetaManagedAgentsAutoPolicy::with(),
            ),
            configs: [
                BetaManagedAgentsWebFetchToolConfigParams::with(enabled: false),
                BetaManagedAgentsWebSearchToolConfigParams::with(enabled: false),
            ],
        ),
        BetaManagedAgentsMCPToolsetParams::with(mcpServerName: 'github'),
    ],
);
```

Within the agent toolset, `defaultConfig` sets the `auto` permission policy, under which a call can pause for approval. The `configs` array holds per-tool settings, and both entries here use `enabled: false` to switch off web fetch and web search.

The MCP toolset entry names its server with `mcpServerName: 'github'`, the same string as the `name` in `mcpServers`. If the server were declared under another name, the toolset entry would use that name too.

No GitHub token appears anywhere in this definition. An agent's MCP declaration carries no authentication: the credential for the server URL is kept in a vault, a credential store that a session attaches when it is created.